**Making the wheel faster or slower in Claude Code**

Wheel scrolling that is too slow or too fast in Claude Code's fullscreen rendering (research preview) can be corrected with a multiplier on the base scroll distance. For the feel of `vim` and similar programs, pick 3. If your terminal amplifies wheel events and accelerated trackpad or wheel movement runs too quickly, go under 1. The range is any positive value with a ceiling of 20. The multiplier is the environment variable `CLAUDE_CODE_SCROLL_SPEED`, which has no effect in the JetBrains IDE terminal.

```bash
export CLAUDE_CODE_SCROLL_SPEED=0.25
```